**Message thread storage and the resumption token**

A message thread stores the complete blocks of a turn paused under Resumable Messages (Claude API beta), while the resumption token is yours to keep. The two don't last equally long: the thread's server storage expires long before the token does. For that reason, keep the conversation and the complete blocks on your side too. If a turn ends with no complete block and you don't resume it, your copy should keep that turn's `assistant` message with empty `content`.